# Design Note: Types That SEP-1577 Changed in MCP Sampling

When the Model Context Protocol (MCP) proposal SEP-1577 was created on 2025-09-30, sampling (a server asking its client for a model response through `sampling/createMessage`) did not support tool calling. Servers either faked tool calls with elaborate prompts and hand-written output parsers or kept to simple, non-agentic requests. Native support called for several changes to types and message rules. This note describes them as accepted; the current MCP specification holds the authoritative requirements.

**Choosing tool behaviour.** The request gained `toolChoice`, whose `mode` takes `"auto"`, `"required"` or `"none"`. The proposal offers these modes to allow the common structured-outputs use case.

**Explicit result strings.** Two strings in `CreateMessageResult` had been underspecified, and the SEP defined them as follows:

```typescript
role: "assistant"
stopReason: "endTurn" | "stopSequence" | "toolUse" | "maxToken" | string
```

The enumerated values give names to known stop reasons, including `"toolUse"`. The trailing open `string` was kept for compatibility.

**One block or many.** `CreateMessageResult.content` and `SamplingMessage.content` both accept a single content block or an array of blocks, for different reasons. For the result, the array form is required in order to support parallel tool calls, and the SEP states that the change is backwards incompatible. A server that assumes a single block in `result.content` needs updating. For `SamplingMessage`, the motive is convenience, because a tool loop is more natural to write when a message can hold several blocks.

**A limit on arrays.** The array form does not permit every mixture. A `SamplingMessage` that contains tool result content blocks MUST NOT contain other content types.